**Decision Guide: Which Checklist Items Apply to a v1 MCP Server**

The Node/TypeScript guide in the mcp-builder skill (anthropics/skills) covers SDK v1, `@modelcontextprotocol/sdk`, for projects already on that version; new servers belong with the v2 guide. Some items in its quality checklist depend on what the server does. The four advanced features are marked "where applicable."

**Does the server have data endpoints suited to URI-based access?** Register them as resources. The guide prefers resources for relatively static or template-based data and tools for operations with side effects or complex workflows.

**Where will clients connect from?** Configure the appropriate transport. Streamable HTTP fits web services, remote access and multiple clients, while stdio fits command-line tools, local development and subprocess integration.

**Do the server's capabilities change dynamically?** Implement notifications, and use them sparingly, only when capabilities genuinely change:

```typescript
server.notification({
  method: "notifications/tools/list_changed"
});
```

The fourth advanced item asks that the code be type-safe with the SDK interfaces.

**Can results get large?** Implement pagination where applicable and provide filtering options for potentially large result sets. Large responses should be checked against a CHARACTER_LIMIT constant and truncated with a clear message.

**What should the server be called?** This item carries no condition. The name follows the format `{service}-mcp-server`, as in `stripe-mcp-server`.